"Help me with whatever comes up" describes an open-ended job, and nothing in those words requires the internet. A Claude Managed Agents agent created for that request should have no web access, and its user should be told how to turn the access on later. The test is the job as it was described: only a stated need for the web warrants access. In the agent toolset this means leaving `enabled` false on both `web_fetch` and `web_search`.